**Showing Claude's reasoning before its answer**

Suppose a developer wants an interface where the user first sees an account of what Claude is reasoning about, appearing piece by piece, and then sees the final reply. Claude Platform supports this: an application can stream a summary of Claude's thinking, show it as it comes in, and follow it with the answer. What the user reads in the first stage is a summary of the thinking. Among Anthropic's thinking examples, the one for this need is called "Streaming thinking summaries."